**Q: I spend ages rewriting Claude's drafts so they sound like me. Is there a way to teach it my writing style once and reuse it?**

Yes. Claude Academy has a use case called "Write in my voice" that does this in Claude Cowork. You have Claude study how you write, and you save the resulting profile as your own custom skill named `/my-voice`. You build that skill yourself; it isn't something that ships ready-made. The use case is listed as taking about 10 minutes. You begin by asking Claude to read your sent messages and describe your tone and style, and afterwards you keep feeding your corrections into `/my-voice` so that later drafts match you more closely.